The Security-Focused PR Reviews prompt for Claude Code Action goes past its OWASP Top 10 list with a second group headed "Additional Security Checks". Here Claude is asked to look for hardcoded secrets or credentials, insecure cryptographic practices, unsafe deserialization, server-side request forgery (SSRF), and race conditions or TOCTOU issues in the pull request under review.

```text
## Additional Security Checks
- Hardcoded secrets or credentials
- Insecure cryptographic practices
- Unsafe deserialization
- Server-Side Request Forgery (SSRF)
- Race conditions or TOCTOU issues
```